Mei leads a financial research team and worries that automated grading of their internal Q&A system would wave through half-right replies.

The recorded end-to-end evaluation in the Claude Cookbook guide "Retrieval augmented generation" (July 2, 2024) shows where its judge model drew the line. Claude 3.5 Sonnet compared answers generated by Claude 3 Haiku with a reference Correct Answer. It marked an answer incorrect when a key point was missed or replaced. One answer named the first of two expected methods properly but substituted `CLAUDEMESSAGES` for the second, and it received `<is_correct>false</is_correct>`.

Additions were treated more leniently. Another answer listed both expected resources and added an unverified third point about the developer community. It passed, because the core points were captured and the extra did not contradict the reference. Mei can use this approach while remembering that a passing answer may still contain unverified material.